`psql` inside the `postgres` container pauses scheduled deployments when you restore self-hosted Claude Managed Agents on Docker Compose. Run the command in the old Compose directory, the one for the release that the backup came from:

```bash
docker compose exec -T postgres sh -c 'psql -U "$POSTGRES_USER" -d "$POSTGRES_DB" \
    -c "UPDATE deployments SET paused = TRUE, next_run_at = NULL WHERE archived_at IS NULL AND NOT paused RETURNING id"'
```

It prints the IDs of the deployments that it paused, and you should save them. The container sets `$POSTGRES_USER` and `$POSTGRES_DB`, so leave them unchanged. Backups older than 0.20.0 don't need the command.